**Why a Claude Code plugin prompts on enable but not on install**

Suppose a plugin's only unset option is optional. Installing it in a session with `/plugin` or `/plugin install` brings up no prompt, since installation asks only when an unset option is marked `required` and lacks a `default`. Turning the plugin on from the **Installed** tab in `/plugin` does prompt, because any unset option is enough there. The prompt in both cases is Claude Code's configuration dialog, which is built from the options in the plugin's `userConfig` manifest key.